The Claude API, Claude Platform on AWS and Claude Models on Google Cloud (Anthropic managed) share the same availability for Agent Skills. On each of the three, Skills can be used through the Messages API and through Managed Agents, and all models are covered in both cases. Agent Skills are modular capabilities made of instructions, metadata and optional resources. Microsoft Foundry is listed separately, with Messages API availability restricted to deployments hosted on Anthropic.